**Q: A colleague's config has `max_items = 0` on the Anthropic environments data source. That has to be a bug, since it asks for zero results, doesn't it?**

It isn't a bug, and it doesn't ask for zero results. In the `anthropic_beta_environments` data source of the Anthropic Terraform provider (public beta), the optional `max_items` argument is a Number that sets the maximum number of items to fetch. If it is unset or 0, all items are fetched, so your colleague's setting behaves the same as omitting the argument. To cap the fetch, give it another number. This block fetches at most 25 environments into `items`:

```hcl
data "anthropic_beta_environments" "capped" {
  max_items = 25
}
```